**Writing the booking integration once**

Hye-jin, a platform engineer at a consultancy, has been asked to connect Claude to the office's room booking API. She worries that whatever she writes will be tied to one app and will need rewriting for the next.

An MCP server avoids that. MCP stands for Model Context Protocol, an open-source standard, so any app that supports MCP can use the same server. She builds the server once. It gives Claude a tool such as `book_room`, and it carries out the booking through the room booking API.

Where she runs it decides who can reach it. A remote MCP server, hosted on the internet, works in chat in the Claude app, in Claude Code, and in apps built with the Claude API. A local one runs on a single person's computer.